`/author-commerce-evals` is the testing command in the Claude Code plugin for Claude for commerce, an open-source blueprint for shopping and merchant agents on Claude. Running it creates an eval suite. The suite includes a runner, a first set of cases written against your own catalog, and a replay gate for CI (continuous integration). It is one of four plugin commands that together cover the path from nothing to a tested agent.